Budget analysts at a city finance office asked Priya, their organization owner, to make a grants lookup service available in both Claude Desktop and the Claude add-in they use with Microsoft 365. She has already set the service up so members sign in with OAuth, and she blocked its delete tool.

In the Claude for Government connector wizard, **Apply to** is where Priya ticks the products that should receive the connector, which is the link to the service's MCP server. The **Microsoft 365** option there means the Claude for Microsoft 365 add-in. That add-in has two limits: it cannot receive a connector that uses OAuth, and it cannot receive one that has any tool switched off. Priya's setup meets both conditions, so as configured the grants connector cannot reach the add-in. She ticks Claude Desktop.